Hannah, an executive assistant, wants Claude to handle meeting follow-ups but worries that a half-finished email could go out to a board member before she has seen it.

Claude Cowork's permission modes address this. There are two. The default, "Ask before acting", makes Claude pause for her okay before each action that touches the outside world, such as sending an email, posting a message or sharing a file. If Hannah leaves the default in place, the follow-up waits for her approval.

The other mode, "Act without asking", drops those pauses: Claude sends, posts and shares with no check-in. She should switch to it only for tools and tasks she trusts. For board correspondence she stays on "Ask before acting", and she might consider the other mode for a routine job she knows well.